Emre Yamangil, Principal Machine Learning Engineer at the personal injury legal AI company EvenUp, commented in Anthropic's customer case study on two internal projects his team built with Claude. One was an AI cost-and-forecasting system that steers EvenUp's model decisions, and the other was a set of agents that debug the company's other agents. "Neither project would have ever been staffed on its own," he said. "Both exist now."